**Keeping research out of the main conversation in a Claude Code cloud session**

Research and parallel work take up room in a conversation, and a Claude Code cloud session can move them into a separate context window so that the main conversation stays lighter. Definitions kept in the repository under `.claude/agents/` are picked up with no extra step, although inside a project the thread determines whether they load. These helpers are called subagents, and Claude spawns them using the Agent tool.